**`time_bucket_width` on Get Cost By Dimension**

`time_bucket_width` sets the time granularity of the Claude API's beta cost report and accepts `1d`, `1h` or `1m`. Once set, the response has one row for each bucket and dimension combination with usage, and that row's `starting_at` and `ending_at` are the bounds of its bucket. The `ending_at` query parameter becomes required. The time bucket also counts toward `limit`, the number of rows per page. Organizations with HIPAA readiness enabled get a 400 error from this endpoint.

```http
GET /v1/organizations/analytics/cost?starting_at=2026-09-01T00:00:00Z&ending_at=2026-09-15T00:00:00Z&time_bucket_width=1d&group_by[]=product
anthropic-beta: analytics-usage-cost-2026-08-24
```